**A colleague told me Claude Enterprise is CMMC certified because Anthropic has a NIST 800-171 letter. Is she right?**

She is mistaken about what the letter is. For Claude Enterprise, Anthropic makes available a third-party attestation against NIST SP 800-171r3, titled "[Anthropic] 2026 NIST 800-171r3 Attestation Letter", and you can obtain it under a nondisclosure agreement (NDA). Anthropic states that the attestation is neither a government authorization nor a CMMC certification. For that reason, customers determine for themselves whether it is suitable for their purposes. If the concern is Controlled Unclassified Information (CUI), Anthropic says most CUI can be processed in a FedRAMP High environment via Claude for Government, Amazon Bedrock, or Google Cloud Vertex AI.